The `agents/` directory tells `ant apply` (`ant` CLI 1.30.0 or later) what a file is: the command infers from the path that a file there is a Claude API agent. When the file is Markdown, its frontmatter carries the agent's configuration and its body becomes the system prompt. Here is `agents/summarizer.md`:

```markdown
---
name: Summarizer
model: claude-opus-5-6
---

You are a helpful assistant that writes concise summaries.
```

Running `ant apply agents/summarizer.md` creates this agent once you approve the plan.